**Scheduling a steady check in Claude Code without writing cron**

You can get a prompt repeated at a regular cadence in Claude Code without composing a cron expression yourself. State the interval in short form, and Claude translates it to cron, sets up the job, and replies with the cadence and the job's ID. Watching a rollout every five minutes, for example, takes one line: `/loop 5m check if the deployment finished and tell me what happened`. Supplying an interval to `/loop` is what triggers this conversion.